**The `scope` string we need for a Claude Tag JWT credential runs to roughly 5,000 bytes. Will the API take it?**

No: `scope` tops out at 4,096 bytes, and a longer value makes the Claude Tag API return `400` with no error code. The same cap applies separately to `token_endpoint`, `issuer`, `audience` and `subject`, so each of the five fields can hold its own 4,096 bytes.

Before trimming the string, check where the service reads scopes. On an `oauth2_jwt_bearer` credential, `scope` is sent only inside the JWT, as its `scope` claim. If the service doesn't read it there, the access token can carry more or less access than you asked for. This API is a beta for Claude Enterprise organizations only.